**New to the browser toolset. When a download begins, where does the ID come from, and which URL do I report if the link redirected?**

You assign the ID yourself. In the Claude Messages API, a file download that starts during a browser toolset call is reported as a `download_started` entry in the `state_changes` array of the `browser_state` block. Its `download_id` is a caller-assigned string of 1 to 4096 characters, and it must stay the same across every state change that reports that download. For `url`, send the final address the file was served from after redirects, not the original link.

```json
{"type": "download_started", "download_id": "dl-1", "url": "https://cdn.example.com/report.pdf"}
```